**My agent's tool needs to reach an outside API from the Vercel sandbox. I'm guessing outbound traffic is restricted by default and I have to allow the host myself?**

Correct. The Vercel self-hosted sandbox quickstart in anthropics/claude-quickstarts gives each sandbox a network policy for egress, meaning outbound connections. That policy allows the Anthropic API host and `registry.npmjs.org`. Any other host that your tools need has to be added in the `Sandbox.create()` call, which the webhook function `api/webhook.ts` makes when it creates a Vercel Sandbox for a claimed managed-agent session.